**Managed Agents outside the first-party Claude API**

*Our team reaches Claude through a cloud provider. I assumed that reusable agent definitions only work on Anthropic's own API. Is that right?*

That assumption is mistaken. Claude Managed Agents agent configurations, which are versioned definitions of an agent's model, system prompt, tools, MCP servers and skills, are offered on four platforms:

- the Claude API
- Amazon Bedrock
- Claude Platform on AWS
- Claude Models on Google Cloud (Anthropic managed)

The status is beta on each of the four, and support is listed for all models. If your provider is Amazon Bedrock, expect some parts of agent setup to work differently there, and check the Claude Managed Agents for Amazon Bedrock guide before you build.